**Glossary: six terms for Claude API agents that think and call tools**

**Thinking.** A Claude Platform feature that lets Claude reason through a problem before it gives its answer. The developer chooses how much of that reasoning is shown.

**The `thinking` field.** The request field that configures the feature. Its values do not mean the same thing everywhere: the effect of a given value depends on which model receives the request, so a setting should be checked against the model in use. One assistant turn runs with one setting. If the setting changes between a tool call and its result, the API returns no error. It serves that request with thinking off, and cached messages miss.

**Assistant turn.** Everything Claude does from a user's input until its full response. A tool loop counts as a single turn even when it takes many requests, because a user message holding tool results continues the turn.

**`max_tokens`.** A limit whose scope is one request. A turn of six requests meets this limit six separate times, so the value puts no bound on the turn's total.

**Task budget.** A target that Claude is given for the full assistant turn. It is the counterpart to `max_tokens` at the wider scope: one is a per-request limit, and the other is a per-turn target.

**Cached thinking block.** With prompt caching in a tool loop, a thinking block is cached together with the tool results that come after it. In the outline below, the first `[thinking]` block is cached with the `tool_result` on the next line.

```text
User:      What's the weather in Paris?
Assistant: [thinking] [tool_use: get_weather]
User:      [tool_result: 20°C, sunny]
Assistant: [thinking] [text: It's 20°C and sunny in Paris.]
```

Either thinking block in this outline may be absent, since Claude decides for each request whether it needs to think.